# Teardown: a five-turn coding session on Claude Sonnet 5

A developer opens an interactive coding tool built on Claude Sonnet 5 and types the following across one afternoon:

```text
Turn 1: Clean up the export code.
Turn 2: I meant the CSV export.
Turn 3: The goal is to stop duplicate rows.
Turn 4: Don't change the column order.
Turn 5: Keep the function signature as is.
```

**What the session shows.** The task becomes clear at turn 2, the intent at turn 3, and the constraints only at turns 4 and 5. An ambiguous or underspecified request revealed piece by piece over multiple user turns tends to be relatively less token-efficient on Claude Sonnet 5, and performance sometimes suffers as well.

**The same request in one turn.**

```text
Fix the CSV export so it stops producing duplicate rows. Keep the column order and the function signature unchanged.
```

Task, intent and constraints now arrive in the first human turn. That placement is important when a product limits required user interactions. A clear and accurate description at the start can help maximize autonomy and intelligence, and it can help minimize extra token usage after user turns.

**What the product team can change.** A multi-turn, synchronous agent like this one and a single-turn, asynchronous agent that works autonomously can differ in token usage and behavior. To maximize performance and token efficiency on Claude Sonnet 5, the tool should add autonomous features such as an auto mode and require fewer human interactions per task.